**Getting the parsed result from an async raw response**

To obtain the parsed result, JSON, text or body of a raw Claude API response inside async Python code, await the call once the project runs `anthropic` 1.x. A line like the first one below is a missed edit. The requirement concerns the async client and covers `parse()`, `json()`, `text()` and `read()` on whatever `.with_raw_response` returns.

```python
result = raw.parse()         # 0.x style, breaks on async 1.x
result = await raw.parse()   # 1.x
```